Exporting the tunnel token once at install time does not cover later sessions on a Docker Compose host for MCP tunnels on Claude Platform (research preview). Each new shell needs the export again, and so does a host that has rebooted. With programmatic access the value is `$(sudo cat data/tunnel-token)`, while the manual flow uses the token copied from the Claude Console. The repetition is necessary because the compose file reads `TUNNEL_TOKEN` from the host environment without a default.